A bakery chain's inventory agent, built on Claude Managed Agents, should post low-stock alerts to Slack. The developer saved a Slack incoming-webhook URL as an `environment_variable` credential in a vault, Anthropic's credential store. The agent calls the URL, and no message ever arrives.

The cause is where the secret sits. An environment-variable credential appears in the sandbox as an opaque placeholder, and the real value is swapped in as the request leaves. That substitution covers request headers and the body only. A secret embedded in the URL path is never substituted. Incoming-webhook URLs carry their secret in the path, so they can't be vaulted, and the same holds for any path-secret endpoint.

Header-based authentication solves it. For Slack, he vaults a bot token and has the agent call `chat.postMessage` with the placeholder in the `Authorization` header, where substitution applies on requests to the credential's allowed hosts.